`MessageBatch`, in the package `com.anthropic.models.messages.batches`, is what the Anthropic Java SDK returns from `client.messages().batches().create(...)` for a new Claude Message Batches API batch. Below, `batchParams` is a built `BatchCreateParams`.

```java
MessageBatch batch = client.messages().batches().create(batchParams);
System.out.println(batch.id() + " " + batch.processingStatus());
```

Its `id()` identifies the batch in later calls to `retrieve(...)` and `resultsStreaming(...)`, while `processingStatus()` reports the batch's status.